**Our Claude Code sessions call a service in the same cluster as the self-hosted Agent Proxy, and nothing monitors port 8081. How do I adjust the network policy?**

For each same-cluster host that sessions call, add an `egress` item to the proxy's NetworkPolicy for that host's pods and port. If your network plugin matches cluster IPs, also allow the cluster IP of DNS and the cluster IPs of those hosts.

Port `8081` is the proxy's health listener. When no monitoring or load balancer reads it, delete the whole `ingress` item, its `ports` included. In the example policy, this is the block to remove:

```yaml
    - from:
        - namespaceSelector:
            matchLabels:
              kubernetes.io/metadata.name: <monitoring-namespace>
      ports:
        - port: 8081
```

If you keep the block, replace `<monitoring-namespace>` with your own.